**Q: My understanding is that in production I can still run `agentpolicy shrink`, but I shouldn't let it write anything. Correct? And what if the agent turns out to need more access?**

That is correct. In the `openshell-policy` quickstart in anthropics/claude-quickstarts, which limits agents in NVIDIA OpenShell sandboxes, `agentpolicy shrink` prints the starting network grants that no session used in its window. During the Run (production) phase it serves as a report: run it without `--apply` and let a person decide.

```sh
agentpolicy shrink --profile <name>
```

When the agent needs more access, there are two routes. One is a change to the profile's `policy.yaml` in a pull request. The other is a return to Discover, the staging phase in which a blocked agent can propose rules.